**Q: Our eval harness prints a dollar cost for every run. Can I put that in the migration report as what we'll pay for the Claude API?**

Check its accounting first. A harness's cost ledger can differ from what an API customer pays, because the harness may count prompt cache reads and writes differently from API billing, which uses exact token counts from the cache breakpoints. The same run can report materially different costs under different accountings. In one measured migration, a 43% reduction against the old-model baseline on the harness ledger came to about 40% once both sides were re-priced the way the API bills. Find out how your ledger prices cache reads and writes before quoting absolute costs, and state the billing basis for every model × effort combination you report.